**I'm writing our runbook and have a single line for "Couldn't verify access" in Anthropic's Verification Portal: wait and retry. Good enough?**

Split it into two lines, because the fix depends on when the message appears.

* **While linking** an AWS account, Google Cloud project, or Azure subscription: wait a minute, then click **Try again**. The cloud can take that long to apply the setup.
* **When refreshing an account that is already linked:** grant the access again. On the **Linked accounts** page, click **Link account**, enter the same account, run the setup shown, click **I've granted access**, and then click **Verify**.

Add a note to the refresh case that the account stays linked in the meantime, so whoever is on call doesn't treat it as a lost link.